`PreSkillShellCommand` is a Claude Code hook event that was added in version 2.1.332 (November 25, 2026). A hook on this event can refuse the inline shell commands of a skill or a command as that skill or command loads. Older versions handle the name differently: on Claude Code 2.1.331 and earlier, a settings file that names `PreSkillShellCommand` opens a dialog at start. Running `claude --version` shows which version is installed.